Explaining a GraphQL API to a client within two weeks of joining is what one junior Client Management employee achieved, Anthropic's case study reports. Three inputs made it possible: client context pulled through the HubSpot Model Context Protocol (MCP) integration, internal documentation from the Notion MCP integration, and Claude's grasp of GraphQL. The API was that of Chronograph, a Claude Enterprise customer whose Customer Success team feeds internal notes, email context, CRM data and product usage metadata into Claude's context windows to manage clients proactively at scale.